# For backend engineers: Claude tools as a typed interface

An engineer who has exposed a function to an outside caller already knows most of what tool use on the Claude API requires. The integration has the same three steps as any other typed interface:

| Step | What it means with Claude tools |
|---|---|
| Define the schema | Describe the operation and the shape of its inputs and outputs |
| Handle the callback | Run the operation when Claude requests it |
| Return a result | Send the output back into the conversation |

One thing is different. The caller is a language model, and it picks the function to call from what has been said in the conversation.

That arrangement is a contract with two sides. Your application declares which operations exist and what their inputs and outputs look like, and Claude determines when to call them and how. Claude executes nothing itself. It emits a structured request, the operation is carried out by your code (or by Anthropic's servers, for tools that Anthropic runs), and the result rejoins the conversation.

Take a library system with an existing function that checks whether a book is on the shelf. Exposing it as `check_availability` makes it a user-defined tool: you write its schema, your code runs it, and your code returns the result. Tools of this kind, which call into application-specific logic, account for the vast majority of tool-use traffic.

The function's body stays on your side. Claude receives two things about `check_availability`, namely the schema you provided and the result you returned, and it never receives the implementation. The catalog query inside the function, and any helper that the function calls, are not part of what Claude sees.